New Claude Code installs on Bedrock, Vertex and Foundry began starting in fullscreen with version 2.1.239, as did new installs on other setups that had been left out earlier. Before that release, these setups did not receive the offer to use the fullscreen renderer. Claude Code 2.1.239 extended that offer, which is made only once, to them.